Three `error_code` values in the beta Claude Tag API concern domains: `domain_already_exists`, `domain_limit_exceeded` and `domain_read_only`. One of them comes with extra information, namely the identifier of a Bundle Domain, recognizable by its `apr_` prefix and supplied in the `domain_id` field. The object that pairs `domain_id` with `domain_already_exists` is `BetaDomainAlreadyExistsErrorDetails`.